**Same Entra tenant, same Anthropic issuer: our AKS pods exchange tokens fine, but a new Container Apps service gets rejected. What could differ?**

Check token lifetime. On Azure Kubernetes Service (AKS), `client_credentials` tokens default to a random 60 to 90 minutes between `iat` and `exp`, though a tenant token-lifetime policy or Continuous Access Evaluation can extend that. Container Apps uses a managed identity, whose tokens last up to 24 hours.

In Workload Identity Federation for the Claude API, the issuer's `max_jwt_lifetime_seconds` caps the lifetime Anthropic accepts. The Connect workload wizard sets `7500`, enough for default AKS tokens. Managed identity tokens are rejected under that value and under the 1-hour default. Edit the issuer and set `86400`, which covers both paths. A longer limit keeps a leaked Entra token exchangeable for longer; if one leaks, disable the federation rule.